**Where new plugins land in a Claude Tag Bundle's list**

New plugins always go to the end, behind the ones already there. Take a Bundle holding P then Q. A request listing S, Q, R, P, where S and R are new and pass the checks, produces P, Q, S, R. P and Q stay as they were, and S precedes R because it was sent first. Reordering isn't something Update Bundle Plugins can do in the Claude Tag API, a beta for Claude Enterprise organizations only.